**Somebody on my team mentioned "MIP labels" in the Compliance API. What are they, and where would I see them?**

MIP labels is another name for Microsoft Purview sensitivity labels. The place to look is the Compliance API Activity Feed, the reverse-chronological record of your organization's activity served at `GET /v1/compliance/activities`. When a member uploads a file to a chat or to a project, the feed shows that file's sensitivity labels. Calling the feed requires the `read:compliance_activities` scope, on either a Compliance Access Key or an Admin API key. Keep in mind that file activities don't include the file's name, so they won't tell you which document a label belongs to by filename.